Granting one group access to the workspace that holds a tenant's Claude Files API uploads, while denying it to another group, can be done workspace by workspace when the deployment is on AWS. The control sits with the cloud provider: an IAM policy names the specific workspace and allows or refuses access. This per-workspace IAM policy is the mechanism on Claude Platform on AWS, and it should be understood before workspaces are trusted for tenant separation.